A gardening-advice app's agent keeps notes such as "tomatoes are in the north bed". A support screen must let staff correct or remove a note and look through its earlier revisions. The developer assumed that notes and revisions both had the usual remove and retire calls.

Claude Managed Agents (beta) holds such notes as memories inside a memory store, and the two levels differ. In Python, memories use `client.beta.memory_stores.memories.create`, `retrieve`, `update`, `list` and `delete`, with no archive. Revisions are memory versions, handled by `client.beta.memory_stores.memory_versions.list`, `retrieve` and `redact`; they have neither delete nor archive.

In Go, under `client.Beta`, these are `MemoryStores.Memories.New`, `Get`, `Update`, `List` and `Delete`, and `MemoryStores.MemoryVersions.List`, `Get` and `Redact`. The screen offers delete on a note and redact on a revision. Memory store endpoints use the beta header `agent-memory-2026-07-22`, which the SDK sets.